A team writing a language-tutoring site in PHP is arguing over ownership. Should the web application also edit the tutor's instructions and tools, or should it only start lessons?

Claude Managed Agents (beta) has a recommended split. The `ant` command-line tool owns the control plane, meaning the creation and updating of agents (stored model, system prompt and tools) and environments. Application code owns the data plane, meaning sessions, the individual runs started with a stored agent ID.

For the tutoring site, a change to the tutor's prompt goes into a version-controlled file and is synced with `ant apply`. The PHP code does only this when a lesson begins:

```php
$session = $client->beta->sessions->create(
    agent: $tutorAgentId,
    environmentID: $environmentId,
    title: 'Spanish lesson',
);
```

Here `$tutorAgentId` and `$environmentId` are values saved earlier. This split keeps `agents->create` out of the request path.